While tidying a build, a firmware engineer finds an old helper library with no identifiable terms of use. He figures that silence probably means anyone can use it freely.

The `oss-review` skill in Anthropic's `ip-legal` plugin, from the anthropics/claude-for-legal repository, does not make that assumption. It has Claude sort each package into one of six categories: permissive, weak copyleft, strong copyleft, public domain, non-OSI, or unknown. A package whose license is unknown is flagged as "needs review" rather than treated as permissive by default.

If the engineer runs `/ip-legal:oss-review` on his dependency list and no license can be established for the helper library, it lands in the unknown category with that flag. The skill also says that anything flagged as license-unknown goes to an attorney before the dependency ships or the code is released.